Santiago, a computer science student, installed a classmate's Claude Code plugin for a group project. The install finished, but the summary included the words `Part of the plugin didn't load`, and he started opening the plugin's files at random to find out what had broken.

Claude Code already recorded the reason. An install summary that includes `The plugin couldn't` or `Part of the plugin didn't load` signals a load error, as opposed to `Plugin is now active.`, which means the plugin is usable in the session. To read the cause, he opens the plugin panel in his terminal session:

```text
/plugin
```

The **Errors** tab in that panel shows why the plugin, or part of it, failed to load. With that message in hand, Santiago can tell his classmate exactly what Claude Code reported.